# Questions and answers: JWKS sources and issuer URLs in Claude API Workload Identity Federation

Workload Identity Federation authenticates workloads to the Claude API with JWTs signed by your own OpenID Connect (OIDC) provider. The provider is registered in the Claude Console as a federation issuer (`fdis_...`), which has an issuer URL and a JWKS source.

**What does the JWKS source control?**
It controls how Anthropic obtains the public keys used to verify the signature on each JWT.

**Which of the three values fits my provider?**
Choose `discovery`, the default, when the provider publishes `/.well-known/openid-configuration` at its issuer URL. Pick `explicit_url` when you want to supply the address of the JWKS endpoint directly. Select `inline` and upload the key set when the issuer cannot be reached from the public internet, as with a private Kubernetes cluster.

**Can my JWKS endpoint run on port 8443 or at a bare IP address?**
Neither works. A URL that Anthropic fetches has to be `https` on port 443, with a public DNS hostname whose addresses are public IPs. IP literals are not accepted.

**My `iss` claim contains an internal hostname. Is federation still possible?**
Yes, with `explicit_url` or `inline`. In those two modes Anthropic treats `issuer_url` as a string to compare, so the public-hostname constraint does not apply to it. Under `explicit_url`, the JWKS URL is still fetched and must meet the constraints above.

**How closely must the issuer URL match the token?**
It must be the exact value of the `iss` claim, for example `https://oidc.eks.us-west-2.amazonaws.com/id/EXAMPLE` for an EKS cluster.

**Should staging and production share an issuer?**
Typically they do not. Each environment gets its own issuer, so a production EKS cluster, a staging cluster, and GitHub Actions count as three.